To find out whether a Claude application works, a developer needs cases to feed it, a mechanism that executes the app on every case, and a method for judging what the app returns each time. Input examples, a runner and grading together make up an eval. Those three components are what Claude assembles with the user during `/claude-api build-eval`, a command of the `claude-api` skill.